**Writing a Go service around Managed Agents. Where does the SDK expose what a session consumed?**

Look at the `Usage` field on the session object. Go and C# capitalize it, and in the JSON it appears as `usage`. Claude Managed Agents (beta) keeps running totals there for the whole session, covering four things: token counts, server tool use, active time, and the tracked list cost.

Timing matters when you read it. Fetch the session after it has gone idle, since that is when you get the latest totals. An abridged JSON response looks like this:

```json
{
  "id": "sesn_01...",
  "status": "idle",
  "usage": {
    "input_tokens": 5000,
    "output_tokens": 3200,
    "active_seconds": 342.5
  }
}
```

All values are cumulative, so each fetch replaces the earlier numbers and should not be added to them.